**Q: Riskified Beacon Integration for Claude Code ships with a whole set of slash commands, right?**

No, it includes just one. The Riskified Beacon Integration plugin, which provides Riskified developer tools for Claude Code, lists a single item under "What's included" on its Claude marketplace page, and that item is a command:

```
/beacon-integrate
```

The listing shows no other commands. The plugin as a whole is described there as automating the integration of Riskified's beacon fraud detection into merchant storefronts, and `/beacon-integrate` is the one command that comes with it.